Participants should get at least 24 hours to review the written informed consent form (ICF) if possible, along with a verbal explanation, answers to their questions, and a clear emphasis that taking part is voluntary and that they may withdraw. All of this happens before study-specific procedures begin, led by the principal investigator or a qualified trained designee, using jargon-free native-language wording at an 8th grade reading level. These procedures form Section 10.1 of protocols drafted with the clinical-trial-protocol skill from Anthropic's anthropics/life-sciences repository.